SAML initiator and SAML nameID format are two settings on the Claude app in OneLogin, and each has one specified value for single sign-on with Claude. SAML initiator is set to Service Provider. SAML nameID format is set to Email. Both belong to the SAML configuration step, and they apply to Claude Team plans, Enterprise plans, and Console organizations with a parent organization that use OneLogin as the identity provider.